An application running on `claude-sonnet-5-6`, `claude-sonnet-5-5`, `claude-sonnet-5` or `claude-sonnet-4-6` can have the Claude Messages API summarize older context automatically at a token threshold. So can one running on `claude-opus-5-6`, `claude-opus-5-5`, `claude-opus-5`, `claude-opus-4-8`, `claude-opus-4-7` or `claude-opus-4-6`. These ten are the Sonnet and Opus models supported by the beta feature called threshold compaction.